**`next_page` in Get Cost By Dimension**

`next_page` is a response field of Get Cost By Dimension (`GET /v1/organizations/analytics/cost`), a beta Claude API endpoint that reports an organization's cost in USD. The field holds an opaque cursor that points to the following page of results, and it is null when `has_more` is false. A client sends the cursor back as the `page` query parameter and leaves every other parameter as it was.

```bash
curl -G https://api.anthropic.com/v1/organizations/analytics/cost \
    -H 'anthropic-version: 2026-10-21' \
    -H 'anthropic-beta: analytics-usage-cost-2026-08-24' \
    -H "Authorization: Bearer $ANTHROPIC_API_KEY" \
    -d 'starting_at=2026-09-01T00:00:00Z' \
    --data-urlencode "page=$NEXT_PAGE"
```

Here `NEXT_PAGE` holds the cursor from the previous response.